NVIDIA OpenShell decrypts a sandbox's HTTPS requests to `api.anthropic.com` and re-encrypts them on the way to Anthropic. In the claude-quickstarts demo for Claude Managed Agents it does this to read each request's method and path, which the network policy matches on. As a result, OpenShell sees the session token, the per-session credential that the worker uses. Inside the sandbox, `ant`, `curl`, and `git` trust OpenShell's certificate through `SSL_CERT_FILE` and equivalent settings that OpenShell itself puts there.